**I'm a clinic student, and some citations in my draft from the Claude for Law School Clinics plugin name a source while others say `[verify]`. I assume the `[verify]` ones are the ones I need to check against a primary source?**

Yes. The plugin tiers its citations so that verification time goes where it matters. A citation retrieved through one of its legal research connectors, CourtListener or Descrybe, carries a tag naming that source and can be traced back. A citation drawn from the model's knowledge or from web search is tagged `[verify]` or `[verify-pinpoint]` and should be checked against a primary source before anyone relies on it. The plugin's README adds that an unflagged statement doesn't let you skip verification, since ABA Formal Opinion 512 requires it regardless.